New hires need to locate documentation, learn who the relevant people are and know what to do next. An agent for that job can be assembled from tools that the Agent SDK workshop (anthropics/agent-sdk-workshop) already provides: the `knowledge`, `schedule` and `memory` tool categories, together with the `researcher` sub-agent. The workshop's name for this suggested agent is Onboarding buddy.